**Memo to a collaboration tools lead: the case for scripting Claude Tag**

Every client engagement at our agency starts with a fresh Slack channel, and each one needs Claude to follow different instructions. Claude reaches those channels through Claude Tag, the feature that makes Claude a teammate in Slack: a colleague mentions Claude in a channel, and the reply arrives in the thread. Someone currently configures each new channel by hand. The Claude Tag API would let our own systems do that configuration and check it afterward.

**Eligibility.** The API is in beta and is offered only to Claude Enterprise organizations, which includes us.

**Scope.** It does two kinds of work. It changes and audits Claude Tag's settings for Slack channels and workspaces, and it controls what Claude can access inside them.

**Where it would help us.** Two of the intended uses are about governance:

- turning Claude on only in channels that we have approved
- auditing Claude Tag settings

Three are about automation:

- storing the configuration in version control
- managing Claude Tag with Terraform
- having a script give a channel its tools

**What it would not replace.** Some tasks remain in claude.ai, and connecting a Slack workspace is one of them. The API assumes that Claude Tag is already set up with at least one Slack workspace or Enterprise Grid, so an administrator has to finish that connection before any script has something to configure.

**Recommendation.** Leave workspace connections to an administrator in claude.ai, and move per-channel instructions and the approved-channel list into code that calls the API.